Moving an insurance-quote explainer into a different Kubernetes namespace seemed harmless, but the service's identity name changed with the move, and the Claude API began returning `401` `authentication_error`. The **Authentication events** tab in the Claude Console names the reason as `match_subject_prefix`.

With Idira Secure Workload Access (SWA), that identity name is a SPIFFE ID, carried in the `sub` claim of a JWT-SVID, the short-lived token that Workload Identity Federation exchanges for an Anthropic access token. The federation rule's `subject_prefix` has to match it.

Decode a JWT-SVID where the workload runs and read `sub`. If it is the SPIFFE ID of your workload, or of the spiffe-helper that writes the token to a file, update `subject_prefix` to match. The two IDs can differ. Match the full ID, and use `*` only if part of the ID changes.